# Troubleshooting: failed requests through a Claude Tag AWS SigV4 connector

In Claude Tag, Agent Proxy signs each request that goes through a custom connector with the **AWS SigV4** credential type. The error you see indicates where the request failed.

## HTTP 502 with `injection failed ("<connection name>")`

When the reason text begins this way, Agent Proxy couldn't sign the request. The reason text names the cause. The causes and fixes for a connector that stores an access key are the same as those for an AWS request that fails after a successful sign-in.

## `SignatureDoesNotMatch`

This response comes from AWS and means the request it received differs from the one Agent Proxy signed. Check two things.

*Do the access key ID and secret access key belong to the same IAM identity?* The form is write-only, so updating only some fields can leave a mismatched set. Re-enter the access key ID, secret access key, and session token together.

*Does your own proxy or gateway sit between Anthropic and AWS?* A second proxy invalidates Agent Proxy's signature if it adds, strips, or reorders headers, or if it re-signs the request. Change **Allowed websites**, the field that lists the hosts the credential is sent to, so that it points at the AWS endpoint directly.

## `InvalidClientTokenId` or a similar token error

AWS returns a token error of this kind when the session token has been dropped or has expired. It is a separate failure from `SignatureDoesNotMatch`. Rotate all three fields: access key ID, secret access key, and session token.